**Design note: placing directory users automatically in Claude for Government**

**Goal.** People added through the agency's directory should arrive in the correct organization with the correct permissions and model access, without an owner editing each user by hand.

**Terms.** In a Claude for Government organization, a role decides what a member can manage. A seat tier decides which models the member can use and how much. The design has to assign both.

**Tenant-level work.** Three pieces sit outside the organization admin portal: single sign-on, the SCIM provisioning connection, and the routing rules that place people in an organization. All three are managed on the Identity and access page of the tenant portal, and the routing rules are in the hands of tenant administrators. An organization owner who finds people landing in the wrong organization should take the matter to a tenant administrator.

**Organization-level work.** Two pages of the organization admin portal cover the rest.

1. On **Tiers**, the owner reviews the seat tiers that Anthropic manages. Where a group needs something different, the owner creates a tier with custom model access and spend limits.
2. On **Group mappings**, the owner maps each directory group to a seat tier and a role. Users added through the directory then land in the right place automatically.

**Example.** A directory group of analysts maps to a custom tier and the **User** role, while a small group of administrators maps to the **Owner** role and a tier suited to their work.

**Constraint.** The **Group mappings** tab shows up in the navigation only when it applies to the organization, so confirm that it is present before relying on this design.